**Deciding whether the DynamicWhere.ex plugin fits a coding task**

DynamicWhere.ex is a Claude marketplace plugin built around one .NET library, which is also called DynamicWhere.ex. Three checks show whether it matches the work at hand.

**Does the project use this library?** The plugin exists to help Claude produce correct C# and JSON for DynamicWhere.ex on Entity Framework Core (EF Core). Its material is the API reference for that library, so it is relevant when the code being written targets DynamicWhere.ex.

**Is the operation one that the library offers?** The description of `dynamicwhere`, the skill inside the plugin, credits the library with filtering, sorting, paging, joins, grouping and aggregation. It says that these are dynamic and JSON-driven and that they work over `IQueryable` and EF Core. A developer who wants results filtered, sorted and paged according to JSON input is asking for three of those six operations.

**Which part of the reference does the task touch?** The plugin's listing says that it carries the library's complete API reference, divided by topic into queries, field-level policies, errors and the reflection cache. The division is there so that Claude reads only the portion a given task requires. A request to write a query points toward the queries topic. A question about a field-level policy points to the policies topic, a DynamicWhere.ex error to the errors topic, and a question about the reflection cache to the topic of that name.